**Q: Am I right that the Common Room plugin treats a reply to my email as worth more than a plain open? And what about meetings?**

Yes. The Contact Signals Interpretation Guide, a reference file in the Common Room plugin's contact-research skill, reads either an email open or a reply as the contact being actively aware of your organization. A reply shows higher intent than an open. For meetings, the guide interprets an attended meeting as a relationship that has been established, and it says to note what type of meeting it was. A demo and a QBR (quarterly business review) are the examples it gives. Both email activity and meeting attendance are listed among the guide's activity signals.